**`ip_allowlist_too_many_ranges`**

`ip_allowlist_too_many_ranges` is an error in the Claude API's beta IP Allowlist, which manages an organization's list of IP ranges. It comes with HTTP status 400 and means the list would grow past the most ranges it can hold.

```
BetaIPAllowlistTooManyRangesErrorDetails
  error_code: "ip_allowlist_too_many_ranges"
  max_ranges: number
```

The number `max_ranges` in the details object states that limit.